Reading a cost table for system prompt edits, the developer of a museum audio-guide chat concludes that switching the guide's persona mid-tour is merely expensive. In production, some of those requests fail outright.

The failures come from prefix checks on thinking blocks. When a request edits the system prompt and also sends an earlier thinking block back, the Claude API can return a 400 error on Claude Fable 5.1, Claude Opus 5.5, Claude Sonnet 5.5, and Claude Haiku 5.5. Anthropic's October 2026 cache-cost tests had such edits accepted under particular conditions: `prefix_mismatch_behavior` was unset, and the API let the failing thinking blocks through. Those prices do not show that the edit always succeeds.

A mid-conversation system message delivers the new instruction without touching the system prompt. In the October 20, 2026 test, a 25-token one read the whole cached conversation and wrote only the new text.